The `admin` role on a self-hosted Claude Managed Agents server is one example of a caller that can read every vault. That reach is needed before you roll back an upgrade, when you save the API's record of each active `wag` credential, the credential type for workload authorization grants (beta). A different caller also works, provided that it has read access to all vaults.